**Arm host, Docker Compose, self-hosted Claude Managed Agents. What command sends a trial alert email?**

Use `cma-server check-mail`. The Docker Compose form is:

```bash
docker compose exec cma-server /opt/cma-server/bin/linux_amd64/cma-server check-mail \
  -config /etc/cma-server/config.yaml -to user@example.com
```

Because your host is Arm, change `linux_amd64` to `linux_arm64` in that path. Swap `user@example.com` for a real address, and run the command once for each recipient. The output says whether the SMTP server accepted the email.

Should you also run the server on Kubernetes, the binary sits at a different path:

```bash
kubectl -n cma-server exec deployment/cma-server -- /usr/local/bin/cma-server check-mail \
  -config /etc/cma-server/config.yaml -to user@example.com
```